# Absent, null and unknown values in Bedrock Managed Agents events: questions and answers

These answers apply to two event types in Managed Agents on Amazon Bedrock (beta): `session.updated`, which reports a change to a session, and `user.mcp_elicitation_response`, which answers an MCP server's request for a person to act.

**A `session.updated` event has no `budget`. Was the budget removed?**
No. The field is included only when the update changed the budget. Removal shows up as `budget` set to null, and a set or replaced budget shows up as the new value.

**What about a missing `title` or `agent`?**
Neither changed. When `agent` does appear, because tools or mcp_servers changed, it is the whole effective agent snapshot and not a list of differences.

**Does missing `metadata` follow the same rule?**
It does not. An absent field or `{}` can mean that nothing changed or that the metadata was cleared, and the event cannot tell you which. Read the session to find out. A `metadata` field with entries is the session's complete metadata after the update.

**My elicitation answer came back with `processed_at` null. Did it fail?**
That value settles nothing. The timestamp is set when the service applies the answer, so the response to a send-events request always has null. That response also returns an event for every answer, applied or not. The list from `GET /anthropic/v1/sessions/{session_id}/events` holds only the answer that was applied.

**An answer has a `response.type` my client does not know. Should it prompt again?**
No. The types are `accept`, `decline` and `cancel`, and more can be added. Count the elicitation as answered.